Two jobs are covered by the pair of skills in one plugin on the Claude marketplace at claude.com: keeping a team's shared memory, and getting a new user connected. Shared memory belongs to the skill called "koalafix", while connection and a roughly one-minute demonstration belong to the skill called "start". The plugin that bundles these two skills is KoalaFix.